**`workflow_run.phase_ended` (Claude Managed Agents, beta)**

`workflow_run.phase_ended` is emitted when a Claude Managed Agents workflow run's plan leaves a phase, or when the end of the run closes that phase. There is one for every `workflow_run.phase_started` event, and `phase_started_id` identifies the event that opened the phase. It always precedes the run's `workflow_run.status_ended`. The event does not say whether the plan finished the phase's work, and it gives no reason for leaving.